**Clearing out aging newsletters, 30 days by default**

Thirty days is the age threshold the email-agent demo (`claude-agent-sdk-demos` repository) uses for archiving TechCrunch, Morning Brew and Hacker News newsletters when no other value is given. The number is set in two places. The parameter schema declares the numeric `daysOld` with `default: 30` and lists nothing as mandatory (`required: []`), and the TypeScript handler falls back to it while destructuring:

```typescript
const { daysOld = 30 } = params;
```

Both belong to the example action template `archive_old_newsletters`, stored as `archive-old-newsletters.ts`.